A home insurance broker's developer has `private-key.pem` on disk and wants a Python script that lets Claude reach customer records at `crm.example.com`, whose login service accepts signed assertions.

The Claude Tag API (beta, Claude Enterprise only, called with an Enterprise Admin API key) adds an `oauth2_jwt_bearer` credential to a Bundle. Claude Tag uses it to sign a JSON Web Token and exchange it for an access token. In the Python SDK:

```python
from pathlib import Path
import anthropic

client = anthropic.Anthropic()

credential = client.beta.organization.claude_tag.bundles.credentials.create(
    "capp_011CZkZjLP1cWxj5EtMmdgbq",
    display_name="Customer records",
    allowed_hosts=["crm.example.com"],
    auth={
        "type": "oauth2_jwt_bearer",
        "private_key": Path("private-key.pem").read_text(),
        "token_endpoint": "https://login.example.com/oauth2/token",
        "issuer": "crm-client",
        "audience": "https://login.example.com",
    },
)

print(credential.id)
```

The Bundle ID goes first, as a positional argument. The key is passed as the file's text. The returned object's `.id` identifies the new credential and starts with `apc_`.